Provision Templates is a group of five Zoom Phone API endpoints, each with its own granular OAuth scope in the Zoom plugin's `granular-scopes.md` reference (anthropics/knowledge-work-plugins). Listing templates uses `phone:read:list_provision_templates`, and getting one uses `phone:read:provision_template`. Adding uses `phone:write:provision_template`, updating uses `phone:update:provision_template`, and deleting uses `phone:delete:provision_template`. Every one of these appears only with an `:admin` or `:master` suffix, for example `phone:read:provision_template:master`.